Some filters in PrivCo's Model Context Protocol (MCP) tools behave in ways that are not obvious. Examples include the use of a state's full name, the distinction between industry and keyword, and the sorting enum, which is the fixed list of values accepted for sorting. Claude gets guidance on these filter semantics from privco-mcp-search, the skill bundled in the PrivCo Data plugin listed in the Claude marketplace.